**`storage_quota_exceeded` in the Claude Files API**

`storage_quota_exceeded` is the Claude Files API error code for an organization whose file storage quota is exhausted. It arrives with HTTP status 400.

```
error_code: "storage_quota_exceeded"
```

The remedy has two steps: delete files to free up space, then retry the upload.